**Is there a way to hook my Melio account up to Claude? I'd like to check on bills without digging through menus.**

Yes. Melio has a plugin listed on the Claude marketplace at claude.com/marketplace/plugins/melio, where an "Add to Claude" link is shown. The plugin connects your Melio account to Claude. The listing sums up its purpose in one line: "Access your financial data, review what's due, and set up bills for secure payment in Melio." In practice, that means you can ask Claude about your business finances in plain language and also take action in your Melio account from the conversation.